**Claude Code on the web: the session network proxy and anthropic.com hosts**

Claude Code on the web gives a session a network proxy, and an environment has a set of allowed domains. Version 2.1.239 (August 21, 2026) routed requests from Bash and other tools to non-API anthropic.com hosts, such as www and docs, through that proxy. As a result, the environment's allowed domains began applying to those requests. The change was described for anthropic.com hosts other than the API.